# Troubleshooting: a built-in server is missing in Claude Desktop on 3P

This entry covers built-in servers, the MCP servers that ship inside Claude Desktop on third-party (3P) deployments.

**The server does not appear in the Add server menu.** Start by checking the right group. In the in-app configuration window, **Add server** shows built-in servers apart from remote templates. Box and the Microsoft 365 remote connector are remote templates, and choosing one merely pre-fills the form for a server that runs outside the app. If the built-in server is absent from its own group, the installed Claude Desktop version is too old to include it. Upgrade Claude Desktop.

**Test this connection says the server is not included.** The cause is the same. Built-in servers are versioned with the app, so each one needs a Claude Desktop version that contains it. Upgrading resolves the message.

**A deployed entry has no effect on some devices.** Older versions that lack the server drop the deployed entry. Upgrade Claude Desktop on those devices.

**The entry is rejected.** Look for mixed fields. A built-in entry in `managedMcpServers` names its server in the `server` field, which takes the place of `url`, `transport` or `command`. When `server` sits beside any remote or stdio field, the entry is rejected. Remove the remote or stdio fields and keep `server`.

**A user wants to add the server, or to remove it.** Neither action is available to users. Built-in servers work through managed configuration only: a `managedMcpServers` entry is the sole way to activate one, and a user cannot remove a server that an administrator deployed.